Two colleagues on a remote design team, one in Chicago and one in Lisbon, both use Claude daily. After a teammate's difficult week, they want to note down where each of them could reach a trained person for emotional support, and they have been guessing at numbers from memory.

The answer depends on the country. In the United States, the 988 Suicide & Crisis Lifeline is available by call or text, which covers the designer in Chicago. For other countries, Claude users can go to claude.findahelpline.com, a directory of crisis helpline services worldwide that ThroughLine maintains, so the designer in Lisbon should look there. For medical emergencies, active injuries, or immediate physical danger, both should contact emergency services (911 in the US, 112 in much of Europe) or go to the nearest emergency room.